`s3:DeleteObjectVersion`, the S3 action that permanently removes an object version, is treated in two ways on a customer-held Enterprise Frontier Safeguards (EFS) bucket built from Anthropic's CloudFormation template. Under `media/` and `safeguards-data/media/`, the role `anthropic-efs-${RoleDigest}-media-erasure` is allowed to call it (RoleDigest is the 20-character value in the stack's role names). Under `slab/` and `safeguards-data/slab/`, the bucket policy denies it with `Principal: "*"`, so no caller succeeds. That deny does not stop the bucket's lifecycle rules, which go on removing slab versions.